**`messages.stream()` took my schema dict in `output_format` last week. Now it's a `TypeError`. Is that a bug in the Python SDK?**

It's an intended change in `anthropic` 1.x. `output_format`, the structured-output argument, no longer supports a raw dict or TypedDict such as `{"type": "json_schema", ...}`. The change takes two forms:

- `messages.stream()`, `messages.count_tokens()` and `beta.messages.stream()` used to accept a dict and now raise `TypeError` for one.
- `beta.messages.create()`, `beta.messages.count_tokens()` and batch params no longer have the parameter at all.

Move the dict to `output_config={"format": {...}}`. Calls that pass a type, such as a Pydantic model class given to `messages.stream()` as `output_format=Order`, keep working and need no edit.